**I'm trying to picture how the day at Code w/ Claude 2026 Tokyo was laid out. When did it start and end, and was everything in one track?**

Sessions were split across a Founder stage, a Builder stage and workshops. The agenda, given in Japan Standard Time (JST), opened with check-in and breakfast from 08:30 to 09:30 and ended with a closing reception from 15:45 to 18:00. Lunch was listed from 11:45 to 13:30.

As examples of the split, the Founder stage hosted "Building AI-native across industries with NTT, Mizuho and Mercari," and the Builder stage hosted "What happens when domain experts can finally build" by Jason Tangen of the University of Queensland. One workshop, led by Karan Sampath of Anthropic, was titled "Tool, skill, or subagent? Decomposing an agent that outgrew its prompt."